An editor's autocomplete fills in half of a plugin address, and a developer building a lesson-scheduling assistant for a music school nearly accepts it without reading. She is setting up Terraform to manage her Claude Platform resources and wonders whether the exact spelling matters.

It does. The Anthropic Terraform provider, currently in beta, has one official source address, `anthropics/anthropic`, and it goes in the `required_providers` block:

```hcl
terraform {
  required_providers {
    anthropic = {
      source = "anthropics/anthropic"
    }
  }
}
```

The reason to check each character is security. A Terraform provider runs with access to her Anthropic credentials, so one installed from any other address could read them. With the correct address in place, `terraform init` installs the provider from the Terraform Registry.